The tools and system prompt portion of the Claude API prompt cache can miss after two kinds of thinking-related change. The first is a new `thinking.type` or `budget_tokens` value, where the outcome depends on the model. The second is a new top-level effort on Claude Opus 5, Claude Sonnet 5, Claude Fable 5, Claude Mythos 5 and earlier models. On other Claude models, a top-level effort change leaves this portion cached, although the messages can still miss.